One `memory_store.deleted` event stands for a whole cascade in Claude Managed Agents. The webhook fires when a memory store is deleted, whether or not it was already archived. The store's memories and their versions are deleted with it, and none of them emits an event of its own, so this event is the only signal. No object remains to fetch afterwards, and the handler should treat the event as final.